Picture a sandbox script that rotates a credential in two calls: the first removes the old one, and the second stores the new one. If the first succeeds and the second fails, the old credential is unusable and no replacement was saved. Claude Managed Agents (beta) users migrating a `limited` sandbox avoid this by never archiving or deleting a vault or a vault credential from the sandbox in order to replace it.